The new Claude experience handles web search without a toggle. Web search is the feature that lets Claude look up current information on the internet with supported models such as Opus 5.5 and Sonnet 5.5, and in this experience Claude searches the web when doing so helps. The steps used otherwise, clicking the "+" button in the lower left corner of the chat window and selecting "Web search" so that a checkmark appears, do not apply to people who have the new experience.